**Q: Mythos sounds like the top tier to me, so I assumed Claude Mythos 5.1 could advise anything. Can it be the advisor for a Claude Fable 5.2 executor?**

It can't. The advisor tool, which is in beta, pairs an executor (the model handling your request) with an advisor (the model that gives it advice), and the advisor must be at least as capable as the executor. For a Claude Fable 5.2 or Claude Mythos 5.2 executor, exactly two advisors qualify: Claude Fable 5.2 (`claude-fable-5-2`) and Claude Mythos 5.2 (`claude-mythos-5-2`). Any other choice returns a 400 `invalid_request_error`, and that includes both Claude Mythos 5.1 and Claude Fable 5.1. Claude Mythos 5.2 is available only to organizations verified through Anthropic's verification programs, so without that access, use `claude-fable-5-2` as the advisor.